**Starting over because of fixed role names: can I reuse my Terraform folder, and what about the leftovers?**

Use a new folder, and don't apply in the earlier one. With Enterprise Frontier Safeguards (EFS, beta), an S3 bucket that has never passed **Test setup** and has fixed-name roles like `anthropic-efs-ingest` was built from an earlier setup file. Anthropic doesn't accept a new bucket with such roles, and changing them won't get the test to pass.

Delete the storage destination, then go through **Connect storage** again with a new bucket name and the file or values that the dialog supplies.

Leftovers come last. Remove the earlier roles only if no other bucket uses them, and after that you can delete the unused bucket.